**`OpenTelemetry::SDK.configure` and the Anthropic Ruby SDK**

`OpenTelemetry::SDK.configure` takes a block with a `config` argument and registers the OpenTelemetry tracer provider, the object that spans (records of single operations) come from. With the Anthropic Ruby SDK, timing matters: the block has to run before the first Claude API call that should be traced. Once it has run, `Anthropic::Client.new` can be called with no arguments at all. The block below sends each span to the console.

```ruby
require "anthropic"
require "opentelemetry/sdk"

OpenTelemetry::SDK.configure do |config|
  config.add_span_processor(
    OpenTelemetry::SDK::Trace::Export::SimpleSpanProcessor.new(
      OpenTelemetry::SDK::Trace::Export::ConsoleSpanExporter.new
    )
  )
end

client = Anthropic::Client.new
```